The Client View quick start for the Zoom Meeting SDK for Web has five steps: check compatibility, preload WebAssembly, load language files, initialize, and join. Language loading must finish before initialization, so `ZoomMtg.init()` sits inside `ZoomMtg.i18n.onLoad()`, and `ZoomMtg.join()` runs in init's success callback.

```javascript
import { ZoomMtg } from '@zoom/meetingsdk';

console.log('System requirements:', ZoomMtg.checkSystemRequirements()); // Step 1
ZoomMtg.preLoadWasm();                                                   // Step 2
ZoomMtg.prepareWebSDK();
ZoomMtg.i18n.load('en-US');                                              // Step 3
ZoomMtg.i18n.onLoad(() => {
  ZoomMtg.init({                                                         // Step 4
    leaveUrl: 'https://yoursite.com/meeting-ended',
    success: () => {
      ZoomMtg.join({                                                     // Step 5
        signature: signature,
        meetingNumber: '1234567890',
        userName: 'User Name',
        passWord: 'meeting-password',
      });
    },
  });
});
```